**Repositories in Claude Code's `diff` mod**

The `diff` mod counts as a session's repositories the one it started in and those of folders added with `/add-dir` or `--add-dir`. A folder the session can already reach does not count as added. A session that started in no repository also has those below its folder: where Claude edited files, then any right inside it, unless that is the person's home folder. With more than one, the pane shows a tab for each, or a menu where there are too many. A click switches repository, as do the left and right arrows while the pane has the keyboard.